# Worked example: a rebrand handled by the brand-style skill

Suppose an owner using Anthropic's Small Business plugin has a new look and says "we rebranded." The plugin's brand-style skill, which manages brand look and output format, prescribes the following course for Claude.

**Playback.** Claude reads the `## Business context` block, where the business profile is kept. Because a brand is already stored, it describes the current Brand colors, Logo and Output preference in plain words: "Right now your pages use a deep green and cream with your leaf logo, and you get visual pages. What's changing?" This spares the owner from re-answering settings that stay the same.

**Capture.** The owner pastes a website link. Claude fetches the site with WebFetch and pulls the logo URL, the tagline and the primary brand colors, taken from the CSS, theme or social-preview image. Had the owner said "navy and warm gray" instead, Claude would translate the words into real colors itself.

**Preview.** Claude renders a small sample page as an HTML artifact in the house style (`shared/artifact-style.md`), containing a title, one stat tile, a short table and a status pill, and asks, "Match?" A tweak such as "less cream" is applied and previewed again.

**Save.** Claude shows what will be stored (Website, Brand colors, Logo, Output preference, plus the Canva brand kit's name and id when the preference is Canva) and waits for a yes. It updates only those fields, using the exact names in `smb-onboard/reference/onboard-checklist.md`, and never overwrites silently.

**Follow-up.** After one line on what changed, Claude offers the Monday brief (`/monday-brief`) or `business-pulse` ("how's the business doing?") so that a branded page arrives immediately. Offers are capped at three, and one declined in the session is not repeated.